**Q: A teammate warned me that a slow `PreToolUse` hook will stall an unattended Claude Agent SDK job, because Claude thinks a person said no. Still true?**

That warning describes older versions. Before Claude Code v2.1.210, a `PreToolUse` callback that timed out was reported to Claude as a user rejection, which made unattended sessions stop and wait for input. From v2.1.210 on, Claude Code still blocks the tool call, but it describes the cause differently. When your other hooks returned nothing or only `allow`, Claude is told that the hook didn't respond before its timeout, and the turn continues. If your job stops and waits after a hook timeout, check which Claude Code version it runs.